A record of started calls, kept by the client itself, is what the remaining pending calls are checked against after a reconnect to a Claude Managed Agents session with async tools (beta). Don't start a recorded call again. Send its result when you have it. If the work was lost, send an error result that says the outcome is unknown. This check comes after calls that need no answer have been filtered out.